**Running several Claude Code agents on one codebase**

Two Claude Code sessions working on the same files end up in conflict, which makes running multiple agents in one shared tree unsafe. The fix is to hand every session a file tree of its own, so that no agent overwrites another's edits. Those independent trees are worktrees. The `--worktree` flag followed by a name launches a session in a new one, here called `feature-auth`:

```
claude --worktree feature-auth
```